**Neither extreme suits a timesheet robot**

Two engineers at a staffing agency disagree about the Claude Sonnet 4.6 agent that fills timesheets in a desktop payroll program. One wants the highest `effort` for accuracy, and the other wants thinking switched off to save money.

Anthropic's internal benchmarking of `computer_20251124`, the computer use tool version that needs a beta header and the only one that Claude Sonnet 4.6 and Claude Opus 4.6 support, favors neither plan. For both models it suggests:

- `medium` as the default, because it has the best ratio of accuracy to cost.
- Staying away from `max`, which costs more tokens and doesn't improve accuracy on UI tasks.
- `low` for cost-sensitive loops. On these two models it consumes fewer output tokens than disabling thinking altogether, since fewer mistakes lead to fewer retries.

The agency would start at `medium` and pick `low` if spending matters most.